**The design-critique skill: an overview**

Anthropic's GitHub repository anthropics/knowledge-work-plugins contains a Design plugin, and one of that plugin's skills is design-critique, defined in the file design/skills/design-critique/SKILL.md. The file is a set of written instructions for Claude. Its purpose is structured design feedback on usability, hierarchy and consistency, and it applies at any stage of a design, from exploration to final polish.

A user can call the skill explicitly with a slash command:

```
/design-critique $ARGUMENTS
```

The argument is a Figma URL, a screenshot or a description of the design. Ordinary requests also trigger the skill. The phrases it names are "review this design", "critique this mockup" and "what do you think of this screen?", and sharing a Figma link or screenshot for feedback counts as a trigger too.

The review follows a critique framework with five numbered dimensions. First Impression (2 seconds) comes first, followed by Usability, Visual Hierarchy, Consistency and Accessibility.

Results are written into a Markdown report. The template opens with Overall Impression, a first reaction of 1-2 sentences that says what works and what the biggest opportunity is. Sections for Usability, Visual Hierarchy, Consistency and Accessibility come next, and What Works Well records positive observations. The report closes with Priority Recommendations, a ranked list of three changes that begins with the most impactful one and gives the why and how for each.